A support-tools developer has users who return to an agent conversation after weeks of silence. Her cluster removes sandboxes idle for 14 days, and she worries about a user who writes on day 15 just as cleanup runs: could the sandbox vanish while it wakes up?

`cma-dispatcher`, which gives every CMA session a sandbox pod on Kubernetes, guards against that race. Its periodic sweep deletes claims under two rules: one for sessions that the API reports ended or missing, and one, enabled by `-retention-days N`, for suspended claims whose `anthropic.com/last-active` annotation is older than N days. Neither rule touches a session whose handoff, the delivery of a work item to its pod, is in flight.

A handoff that resumes a suspended sandbox also stamps `anthropic.com/last-active` before it does so, which refreshes the date that the retention rule reads.